# One process or one container per session: dispatch in Managed Agents self-hosted sandboxes

A Managed Agents environment created with `config.type: "self_hosted"` keeps the agent loop on Anthropic's side and moves tool execution to your infrastructure. Your code collects work items from a queue and executes tools for the sessions they belong to. There are two levels at which to do this.

The high-level option is `EnvironmentWorker.run()`, which polls the queue and executes tools inside a single process. The mid-level option, the work poller, separates the two jobs. A thin orchestrator iterates over the poller and, for every `work` item it yields, starts a fresh container. Choose the poller when each session should have a container of its own.

| SDK | How the poller is created |
|---|---|
| Python | `client.beta.environments.work.poller(environment_id=, environment_key=, drain=, block_ms=, reclaim_older_than_ms=, auto_stop=)` |
| TypeScript | `new WorkPoller({client, environmentId, environmentKey, autoStop})`, from `@anthropic-ai/sdk/helpers/beta/environments` |
| Go | `environments.NewWorkPoller(ctx, client, environments.WorkPollerOptions{EnvironmentID, EnvironmentKey, BlockMs, ReclaimOlderThanMs, Drain, AutoStop: param.NewOpt(false)})` |

A Go program walks the results with `poller.Next()`, `poller.Current()` and `poller.Err()`.

Four options shape the poller's behavior, given here in their Python spelling:

- `block_ms` takes a value from 1 to 999. Passing `None` makes polling non-blocking.
- `reclaim_older_than_ms` picks up items again when the worker holding their lease has died.
- `drain` ends the iteration as soon as the queue has no more items.
- `auto_stop` posts a stop signal after the iterator exits.

The last option depends on who is responsible for stopping. When the container you launch makes the stop call itself, set `auto_stop` to `False` so that the poller leaves that job to the container.